A user of the Brand Voice plugin from Tribe AI has three slash commands to run in Claude Cowork. Searching for brand materials starts with `/brand-voice:discover-brand`, which is defined in `discover-brand.md`. Producing guidelines starts with `/brand-voice:generate-guidelines`, defined in `generate-guidelines.md`. Writing content against those guidelines starts with `/brand-voice:enforce-voice`, defined in `enforce-voice.md`. The three definition files make up the plugin's `commands/` folder.

```
/brand-voice:discover-brand Acme Corp
```